**We linked our AWS account for Anthropic's Cyber Verification Program and the status says Linked. I assume nothing else is needed?**

One step is left. For the Cyber Verification Program on an AWS account or a Google Cloud project, you also have to turn on program access for the linked account. Linking in Anthropic's Verification Portal leaves this as a separate action.

The **Linked** status on the account's page tells you that the link was verified, and turning on program access follows from there. The Linked cloud accounts page in the Claude Platform documentation covers how to turn on program access.